**Does Claude Code have to Read a file before editing it if it already grepped that file?**

Not when the search covered a single file. Claude Code has a read-before-edit check, which requires a file to be viewed before the Edit tool changes it. Version 2.1.160, released June 2, 2026, let single-file `grep`, `egrep` and `fgrep` commands satisfy that check, so Edit no longer requires a separate Read after the file was viewed with `grep`. The condition to keep in mind is "single-file": the change was stated for commands that target one file. Before 2.1.160, a separate Read was needed after such a search.